Priya runs a backend for an insurance firm that lives entirely on AWS. She already has an agent defined and wants to start it from a shell script, but she doesn't know which address to call or which headers the call carries.

What she needs is the Create Session call of Managed Agents on Amazon Bedrock, a beta API. A session is created with `POST https://bedrock.$AWS_REGION.amazonaws.com/anthropic/v1/sessions`. The documented example sends three headers besides the AWS credentials: `Content-Type: application/json`, `anthropic-version: 2026-10-21` and `anthropic-beta: managed-agents-2026-04-01`.

```bash
curl https://bedrock.$AWS_REGION.amazonaws.com/anthropic/v1/sessions \
    -H 'Content-Type: application/json' \
    -H 'anthropic-version: 2026-10-21' \
    -H 'anthropic-beta: managed-agents-2026-04-01' \
    --aws-sigv4 "aws:amz:$AWS_REGION:bedrock" \
    --user "$AWS_ACCESS_KEY_ID:$AWS_SECRET_ACCESS_KEY" \
    -H "x-amz-security-token: $AWS_SESSION_TOKEN" \
    -d @session.json
```

Here `session.json` is her own file holding the request body, with fields such as `agent` and `environment_id`. A successful call answers with status 200 and the new session object.